Gather details, call the tool, confirm to the user: this is the flow that example Claude Code plugin commands follow in the plugin-dev toolkit's mcp-integration tool-usage reference. The full Model Context Protocol (MCP) tool name is written in the instruction step itself, in addition to appearing in the command's `allowed-tools` list. The "Asana Task Management" example applies the flow to creating a task:

```markdown
To create a task:
1. Gather task details:
   - Title (required)
   - Description
   - Project
   - Assignee
   - Due date
2. Use mcp__plugin_asana_asana__asana_create_task
3. Show confirmation with task link
```